**Q: Can't attach a budget to a session. Self-hosted Claude Managed Agents, and one agent uses a model ID we mapped ourselves. Related?**

Very likely. A session can have a budget only when every one of its models has a price, so a single unpriced model blocks it. Check whether the ID that you added or mapped begins with a known model's ID. If it doesn't, supply the price yourself under `pricing.models` in the server's YAML settings file, using your own ID in place of `acme-sonnet`:

```yaml
pricing:
  models:
    acme-sonnet:
      input: "3"
      output: "15"
```

Both values are US dollars per million tokens, and the quotes are required. This setting has no environment variable. Restart your servers after the edit so that it takes effect.